A chemistry undergraduate wants a clickable molecule viewer for exam revision, but he keeps stalling on the first message to Claude because he doesn't know which technical details it needs.

Treating the prompt as a design brief solves this. A good request to Claude for an interactive diagram tool covers four things:

- what he is learning
- how he wants to interact with it
- where the data comes from
- his aesthetic standards

He doesn't have to know the technical constraints on day one. He can begin with only the experience, for example "I want to hover over each part of a structure and read what it does, in a calm, textbook-like style." When a build trips over something specific, he folds that constraint into the prompt as he discovers it.